Before a user sees any part of a lease abstract, each quoted clause is located in the lease PDF and each figure and date is checked. That order of work, verification first and display afterward, is what the Claude marketplace listing claims for CREparser Lease Abstraction, a connector that turns an attached lease into a summary of its terms.